**`BetaComputerKeyToolUseBlock`**

`BetaComputerKeyToolUseBlock` is the `tool_use` block for a key press in the computer toolset of the Claude beta Messages API. It has `name: "key"` and `toolset_name: "computer"`. Its input, `BetaComputerKeyInput`, holds `text`, the key or key-combination to press, and an optional `repeat`, which defaults to 1 and ranges from 1 to 100.

```json
{
  "type": "tool_use",
  "id": "example_id",
  "name": "key",
  "toolset_name": "computer",
  "input": {"text": "ctrl+s"}
}
```